Self-hosted runners that use the Claude Code Agent Proxy (public beta) need four things: the proxy's address, trust in the proxy's certificate authorities (CAs), a non-root user to run as, and outbound reach limited to what the runner egress rule allows. Their identities are restricted as well. Any identity that sessions can use, including a runner's cloud identity and its Kubernetes service account, must hold none of the rights that are ruled out to protect the Agent Proxy VM and its disk.